**Pooled budgets in Claude**

A pooled budget is one monthly amount that a whole group shares. Anthropic announced the feature for Claude Enterprise accounts in the Claude changelog, under the title "A team can now share one monthly budget."

The feature addresses uneven use within a group. Some members rely on Claude heavily and can reach an individual limit early in the month, while colleagues in the same group leave budget unspent. According to Anthropic, a shared amount makes that outcome less likely. The claim is about likelihood: heavy users can still be stopped.

They can be stopped because the pool does not replace individual limits. Each request that a member sends is counted twice, once against that member's own limit and once against the pool. Two separate conditions can therefore end a member's usage. The first is that the member's own limit runs out. The second is that every pooled budget the member can use has been used up. Either condition is sufficient alone, so money left in the pool does not help a member whose own limit is exhausted, and room under a personal limit does not help once all of that member's available pools are spent.

Availability depends on the type of plan. Pooled budgets are offered on usage-based Enterprise plans. They are also offered on Standard or Premium seat plans, provided that usage credits are enabled, and on those seat plans the pooled budget applies only to usage credits.